**Starting EFS with no organization setup done**

*We haven't touched any organization setup for Enterprise Frontier Safeguards. Can I jump straight to asking for approval of our app-wide profile, and which tool should I use for the workspace part?*

Set up your organization first; getting the whole-application user profile approved comes after that. For the workspace step of the setup, use the Claude Console.

The Console is where the question about your end users might come up, either when you create the workspace with Enterprise Frontier Safeguards (EFS) on or when you turn on EFS for it. Whether it asks decides how you get the profile if none is approved yet. These steps are for Claude Platform; on a cloud platform, ask your account team before creating user profiles.